**Q: I haven't linked any apps yet, but I do have CSV exports. I gather I can still start the reporting, restocking and Monday briefing commands in Anthropic's Small Business plugin. True?**

True for all three. `/report-pack` starts with any one data connector or with a CSV, so an export is enough. `/restock` starts with Shopify, Square or a CSV, which means your file can stand in for a storefront connection.

`/monday-brief` has no gate at all: it needs no connector and degrades gracefully when tools are absent. A gate here is the condition a command must meet before it starts, and for `/report-pack` and `/restock` a CSV counts as meeting it.